Halfway through tagging ten thousand stock photos, an agent on Claude Managed Agents goes quiet. The developer's monitor flags it as a crash and is about to start the job again from the beginning. The session's stop reason reads `budget_reached`.

This is a pause, and the session can continue. The stop reason arrived with session budgets on August 7, 2026. A budget is a hard cap on a session's spend, priced at public list rates, and a session that reaches it pauses with `budget_reached` instead of starting new model requests.

Two actions resume the session: changing the budget or removing it. If the developer raises the cap, the amount is in cents, so "500" is $5 and "2000" is $20. The monitor should treat `budget_reached` as a request for a spending decision and leave the session in place.